**Q: Why does `AccessToken: "xoxp-new-..."` fail to compile when rotating a Managed Agents vault credential? A bare string worked at creation.**

The create and update structs in the Go SDK type their tokens differently. When adding an MCP OAuth credential to a vault, `anthropic.BetaManagedAgentsMCPOAuthCreateParams` takes the access token as a plain string, and its refresh params take the refresh token the same way. For rotation through `client.Beta.Vaults.Credentials.Update`, both tokens are wrapped in `anthropic.String`:

```go
OfMCPOAuth: &anthropic.BetaManagedAgentsMCPOAuthUpdateParams{
    AccessToken: anthropic.String("xoxp-new-..."),
    ExpiresAt:   anthropic.Time(time.Date(2026, time.May, 15, 0, 0, 0, 0, time.UTC)),
    Refresh: anthropic.BetaManagedAgentsMCPOAuthRefreshUpdateParams{
        RefreshToken: anthropic.String("xoxe-1-new-..."),
    },
},
```

The `Refresh` field changes type as well: on update it is `BetaManagedAgentsMCPOAuthRefreshUpdateParams`, not `BetaManagedAgentsMCPOAuthRefreshParams`. `ExpiresAt` uses `anthropic.Time` in both cases.